The Default Workspace is the single workspace that exists in the new Anthropic organization created when you set up Claude Models on Google Cloud (Anthropic managed). That organization is made for your Google Cloud project and is separate from any Anthropic organization your company already has. Everyone who calls the service needs the Default Workspace's ID. Workspace IDs start with `wrkspc_`, as in the placeholder `wrkspc_01AbCdEf23GhIj`.